When a helper or adapter in the Anthropic SDK for C# emits a feature that requires a beta flag, the flag should be added automatically and combined with whatever the caller set in `Betas`. Overwriting would clobber existing values, and a second header line is also ruled out, since `anthropic-beta`, like the helper-telemetry header, is a comma-joined set. The right move is to append and remove duplicates, for which `Anthropic.Core` already has a merge helper, while sending only one `User-Agent`. CLAUDE.md in anthropics/anthropic-sdk-csharp calls the mistake "Clobbering headers."